A missing Managed Agents entry marks four of the seven platforms where Claude can be traced with OpenTelemetry, the vendor-neutral standard for recording requests step by step. Tracing of the Messages API is still Available on them for all models, so failed or slow requests can be debugged from their traces. The four are Microsoft Foundry, Claude Models on Google Cloud (Google managed), Amazon Bedrock, and Amazon Bedrock (bedrock-runtime).